**Shouldn't my personal benchmark stick to tasks Claude can handle? Including ones it fails seems pointless.**

The failures are the useful part. Items that Claude fails today are the ones that will reveal progress later, so a personal benchmark should include tasks Claude can't do yet. The drafting prompt in Claude Academy's beta course "AI Fluency for Scientists" builds this in for a five-item benchmark with the line:

```
Make at least two items hard enough that you would probably fail them today.
```

Two other rules go with it: base the benchmark on your own work, and keep it small.